TomTom Maps is a plugin listed in the Claude marketplace at claude.com/marketplace/plugins/tomtom-maps. Its listing summarizes what it supplies in one line: "TomTom maps, routing, geocoding & traffic data". The page carries an "Add to Claude" button, which is how the plugin is added to Claude.